Sending an account ID along with a federated token request does not select the account. In Claude Platform's Workload Identity Federation, where an identity provider's JWT is exchanged at `POST /v1/oauth/token`, the acting service account follows from the federation rule being evaluated, which the body identifies in `federation_rule_id`. The account ID can therefore be left out altogether. When a request does carry it, in the field `service_account_id`, the value has to match the `svac_...` ID of the account that the rule targets.